A hotel concierge chatbot has one function, which checks spa availability. Its developer considered writing a keyword filter so that the function would be offered only when guests mention massages, fearing that "good morning" would trigger a lookup.

Claude's tool use in the Messages API makes that choice already. The `tool_choice` parameter defaults to `{"type": "auto"}`, under which Claude weighs, turn by turn, whether to call a tool or simply reply. A call happens when two things hold: the request matches the capability in the tool's description, and the answer isn't in the conversation yet. "Any massage slots at four?" meets both. A greeting is a conversational turn, a welcome poem is a creative task, and "What is a sauna?" is stable knowledge, so Claude answers those three directly. A guest asking again about slots that were just listed can be answered from context.